**Form Creator: a Jotform plugin for Claude**

Form Creator is a plugin in the Claude marketplace, listed at claude.com/marketplace/plugins/form-creator. It creates Jotform forms and graded quizzes, and the starting material can be either a description of the form or a file. To use it with existing forms, a person connects a Jotform account, and the plugin then works with the forms that this person can access.

The listing describes two further areas of work beyond creation. The first concerns forms that already exist. According to the listing, Form Creator can find such a form, preview it, edit its fields or its notifications, and get a share link or embed code for it. The second concerns the answers that come back, which the listing calls responses or submissions. The plugin is described as able to review responses, compare answers, and export selected submissions to CSV or Excel.

Under the heading "What's included", the listing shows six skills. A skill here is a named part of the plugin that comes with a description of what it does and when to use it. The six names are:

- analyze-submissions
- create-form
- display-form
- edit-form
- list-forms
- list-submissions

Four of these names refer to the forms themselves: create-form, display-form, edit-form and list-forms. The other two, analyze-submissions and list-submissions, refer to what people sent in after filling a form out.